Importing MCP servers from Claude Desktop into Claude Code on WSL may leave some servers out. A server is passed over if its values resemble Windows paths or rely on variables that are not set, and the skipped servers are named. The import also states the config file it is reading. Claude Code 2.1.333, released November 30, 2026, brought this behavior to `claude mcp add-from-claude-desktop` on WSL.